**Q: What evidence should I demand before approving removal of the direct Anthropic route from the Helm egress policy of our Claude Enterprise MCP tunnel? The engineer attached `relay authenticated` log lines.**

A: Ask for passing `doctor` output from each pod. A tunnel client without the forward proxy's address connects directly to Anthropic and still passes the `relay authenticated` check, then loses its connection when that route closes. After the rollout ends and no old pod remains, run this per pod, replacing `<pod>` and using your install name if it isn't `mcp-tunnel`:

```bash
kubectl -n mcp-tunnel exec <pod> -c tunnel-client -- \
  /tunnel-client doctor --config /etc/tunnel-client/config/tunnel-client-config.yaml
```

It passes when each of the two `relay.anthropic.com` hostnames has a `path` line naming the forward proxy and an `auth` line starting with `OK`. The `path` lines start with `SKIP`, which is expected.